An infrastructure engineer named Tomás hosts his company's Claude Code plugin catalog on a server that turns away requests without credentials. His tokens expire quickly, and he is tired of pasting fresh ones into settings.

Claude Code has two authentication fields for a marketplace source of type `url`, the type that links directly to a `marketplace.json` file. The first is `headers`, a map of HTTP headers that Claude Code sends with the fetch, meant for authenticated hosts. It suits values stable enough to write down. The second is `headersHelper`, a command that prints headers whose values are too short-lived to list in `headers`.

Since Tomás's tokens are short-lived, `headersHelper` is the fit: he sets it to a command that prints the current headers. His team must run Claude Code v2.1.238 or later, because `headersHelper` requires that version.